**Settling caching first**

Caching is decided before the model, effort and thinking sweep in a measured latency search, an eval-based comparison of speed changes on the Claude API. The test times one representative request shape cold against cached, repeatedly. If caching is kept, it joins the baseline, the setup that candidates are compared with. It still has to meet the eval: where the search itself turned caching on, the first pass includes one baseline without it.